**Q: Can I run `claude --bg -p "refactor the parser"` to get a non-interactive job in the background?**

No. Claude Code doesn't allow `--bg` together with `-p` or `--print` in one `claude` invocation, because the two flags ask for incompatible things. `--bg` starts a background session, which you attach to later with `claude agents`. `--print` (short form `-p`) runs non-interactively and never starts the interactive session that `claude agents` attaches to. A job launched with both flags would be unattachable. From v2.1.198, Claude Code reports this as a `--bg and --print conflict`. Choose one flag: `--bg` for a session you return to later, or `-p` to have the result printed.